# Runbook: silence on a stream from a self-hosted Claude Managed Agents server

An operator who is following a session's event stream on a self-hosted Claude Managed Agents server should know two durations. They measure different things and call for different responses.

## About 3 minutes: a tool call that no worker takes

Built-in tools such as `bash` run on a worker that serves the session's environment, and such a call usually proceeds without pausing the session. When a call sits unclaimed for about 3 minutes, the session pauses, with `requires_action` as its `stop_reason.type`.

*Response:* send nothing, since this pause asks no answer of client code. Leave the stream open. When a worker runs the call and returns its result, the turn picks up again.

## 10 minutes: a stream with no events

The server can close a stream that has gone 10 minutes without an event. The agent may still be working at that point, so a closed stream is not evidence that the turn is over. A simple Python loop over `client.beta.sessions.events.stream(session_id)` makes no attempt to reconnect.

*Response:* look at the session's status. Run `ant beta:sessions connect` with the session's ID, or select the session under **Sessions** in the console on your server. The console shows a session that was started with the server API key only to administrators.

## Before sending the next message

Suppose the stream closed during a long turn and you want to ask a follow-up with a script that stops reading when a turn ends. Hold the message until the session is idle. If the earlier turn is still in progress, its end can stop the script, and the reply to the follow-up would not yet have arrived.